Auto, the beta model router for Claude Enterprise, makes two selections whenever a new chat begins in the unified Claude experience. It picks the model that will answer, and it picks the effort level for that chat. The choice is made per new chat, so two separate conversations can end up with different models or effort levels. Anthropic announced Auto in beta on December 14, 2026, for eligible organizations.